The Document Identification part of the Q3 FY2023 report, in the sample output of the Claude Cookbook recipe "Using Haiku as a sub-agent", lists what Claude Haiku 5.5 could read from Apple's PDF page images. It gives the document type, the fiscal quarter, the period-end date of July 1, 2023, and the scope, which is unaudited quarterly statements with nine-month comparisons. For the filing or release date, the model supplied no date and wrote "Not explicitly stated in the provided document excerpt".